Idris, a product manager at an identity vendor, is preparing slides on his company's Model Context Protocol (MCP) work for a community call. One slide explains a technical limit in the product. Another shows unannounced pricing and a confidential customer list, which he added to prove the work matters.

The second slide has to go before he presents to the MCP Authorization Interest Group. Competitively sensitive or non-public business information is out of scope for the group, per the MCP Antitrust Policy. The group's calls and its `#auth-ig` Discord channel are open to anyone. The first slide can stay, because vendor-reported constraints on what an authorization server or identity provider can or cannot implement are in scope as deployment experience.